An online shop's owner runs a macOS 27 inventory tool and wants fresh descriptions for thousands of products. The developer would like to hand the whole pile to Claude as one job instead of looping over items.

That goal corresponds to batch processing, which is not available through Claude for Foundation Models. This beta Swift package makes Claude a server-side model in Apple's Foundation Models framework, and it carries only the Messages API capabilities that Apple's provider protocol can express. Batch processing is among the features left outside.

Within the package, the tool asks for descriptions through ordinary `LanguageModelSession` calls such as `respond(to:)` or `streamResponse(to:)`. If such a loop hits HTTP 429, the error surfaces as `LanguageModelError.rateLimited`, and the app can queue the request. A true bulk job has to be submitted by some route other than this package.